**Where Ankra cluster backups travel**

Cluster backups and migration data on Ankra move through S3-compatible buckets called backup vaults, reached with `ankra backup vaults`. A stateful stack is protected by backing it up into such a vault, and it can later be restored from that vault. The Ankra plugin in the Claude marketplace gives Claude a skill for both protecting and restoring, under the name `ankra-backups`.